**Q: I just made my first local recording with the Zoom Meeting SDK on Windows, and I honestly can't tell where the video went. Where should I look, and can my code find out by itself?**

Check the user's Zoom recordings folder. By default that is `%USERPROFILE%\Documents\Zoom\`, and the recording sits in a meeting subfolder named in the form `Meeting ID - Date/`, according to the Zoom plugin's local-recording guide in Anthropic's knowledge-work-plugins repository. Your code can get the exact path from `onRecording2MP4Done()`, the listener callback for completed MP4 conversion. The guide notes that this callback requires `EnableLocalRecordingConvertProgressBarDialog(false)` before the meeting starts.

```cpp
virtual void onRecording2MP4Done(
    bool bsuccess,
    int iResult,
    const zchar_t* szPath
) override;
```